To pull names, skills and employment dates out of résumés, a recruiting platform defined a dummy tool called `record_candidate`. The tool never ran; the code compelled Claude to call it and read the arguments as JSON. On Claude Sonnet 5.6, that request now returns a 400.

The trick relied on forced tool use in the Claude API: `tool_choice` set to `{"type": "tool", "name": "record_candidate"}` or `{"type": "any"}`. Claude Sonnet 5.6 rejects both values, as do Claude Sonnet 5.5, Opus 5.6, Opus 5.5, Fable 5.2, Fable 5.1, Mythos 5.2 and Mythos 5.1.

When a forced call existed only to extract JSON, the replacement on these models is structured outputs, configured through `output_config.format`. The developer can delete the dummy tool and the forced `tool_choice`. Switching to `{"type": "auto"}` with a prompt instruction is the other route, but `auto` does not guarantee a call and needs a check and retry.